`claude_tag_monthly_active_user_count` is the monthly Claude Tag figure in the Claude API's Get Activity Summaries response (`GET /v1/organizations/analytics/summaries`, for Claude Enterprise organizations using a `read:analytics` key). It counts Slack users active in Claude Tag over a 28-day rolling window. That window is shorter than the one behind `office_agent_monthly_active_user_count` (Claude in Office) and `science_monthly_active_user_count` (Claude Science), both of which look back over a 30-day rolling window.